The sales team has had Claude reading the CRM in its Slack channel for weeks. Now customer success wants the same thing in theirs, and Ingrid, the admin, is about to dig out the key and enter it a second time.

She doesn't have to. In Claude Tag, a credential connected from a workspace's or channel's page is added only to that place, which explains why customer success can't use it yet. To use it in more places, Ingrid opens the connector's page, goes to **Assign access**, and picks the credential in each place's row. If the customer success channel isn't listed, she selects **Add place**.

The kind of place matters. A channel's credential covers that channel, while a workspace's credential reaches every channel in the workspace, so she adds the single channel when that is all she intends.